**Code review: a background compaction swap that loses turns (Python SDK)**

The change under review adds background compaction, a Claude API beta (`compact-2026-09-04`) that summarizes a conversation while it keeps running. Here `history` is the message list, `pending` is a `Future` holding the in-flight compaction request, and `sent` is the number of messages that request held. The submitted swap was:

```python
summary = pending.result()
history[:] = [{"role": "assistant", "content": summary.content}]
```

**Comment 1: the slice is too wide.** Replacing the whole history suits the ordinary compaction loop, which waits for its response. In the background version, turns were appended during the request and this line discards them. Replace only the first `sent` messages.

**Comment 2: `stop_reason` is never checked.** A value other than `"compaction"` means the request failed to produce a summary, and the full history must stay untouched.

**Comment 3: don't block mid-conversation.** Test `pending.done()` at the top of each turn, and if it is true, swap before that turn's request goes out.

**Comment 4: handle the end of the loop.** A request may still be in flight after the last turn. Wait for it there and swap, or the summary is lost before the conversation is saved or continued.

Suggested version:

```python
def swap_in(history, summary, sent):
    if summary.stop_reason == "compaction":
        history[:sent] = [{"role": "assistant", "content": summary.content}]

# top of each turn
if pending is not None and pending.done():
    swap_in(history, pending.result(), sent)
    pending = None

# after the loop
if pending is not None:
    swap_in(history, pending.result(), sent)
```

With this code, a request that held messages 1 to 5 yields the block followed by messages 6 to 8, if those three arrived while it ran.